**Service tiers and linked billing**

Service tiers are a Claude Platform feature through which a request can draw on your organization's Priority Tier capacity. Linked billing, found among the Messages API features, concerns payment instead of capacity: your customers cover the Claude usage in your product, and they pay through their own Claude organization.